**Checking that permitted users still get into Claude for Government**

A successful request through your proxy, made while the allowlist holds your agency's real tenant ID, shows that permitted users keep normal access to Claude for Government. Run this check after testing a block with an ID you do not own: change the value to your real ID and send the same request again. The value being tested is the `Anthropic-Allowed-Tenant-Ids` header, the mechanism behind tenant restrictions.